**Which model ID goes where in a two-model pipeline**

Tomasz is writing a Python script in which one Claude model reads documents and another directs the work. He knows the models by name but needs the exact strings for his API calls.

The Claude Cookbook recipe "Using Haiku as a sub-agent" has this same split. The sub-agents, which extract information from earnings PDFs, run on Claude Haiku 5.5 with the ID `claude-haiku-5-5`. The orchestrator, which writes the prompt that those sub-agents follow, runs on Claude Opus 5.5 with the ID `claude-opus-5-5`. With Anthropic's Python SDK, the ID is the `model` argument:

```python
from anthropic import Anthropic

client = Anthropic()
MODEL_NAME = "claude-haiku-5-5"  # extraction sub-agents

messages = [{"role": "user", "content": [{"type": "text", "text": "Write an extraction prompt."}]}]
response = client.messages.create(model="claude-opus-5-5", max_tokens=2048, messages=messages)
```

The recipe's extraction calls pass `model=MODEL_NAME` instead.